**Network team here. What must be reachable for the Salesforce plugin in Claude Desktop, and is Git still mandatory on every laptop?**

Git is a requirement only for older versions. Devices running Claude Desktop before version 20.12914.0 need Git installed in order to fetch the Salesforce plugin marketplace.

The network requirement applies to every version. Devices need outbound HTTPS access to:

- `github.com`
- `api.salesforce.com`
- your organization's Salesforce login host

For the last item, look at the authorization server in the `salesforce` MCP server entry. The standard value is `https://login.salesforce.com`, and an admin may have entered the org's My Domain login URL or a sandbox's login URL instead.